After an acquisition, a pet-care group has several organizations under one parent organization. Its integration developer keeps a config file with a separate secret for each and would like to collapse them into one.

A new key that works across all organizations under a parent organization is possible only when two conditions hold. The parent organization must be enrolled in Centralized Management, and it must include a Claude Enterprise organization. If either condition is missing, the config file is already the right design: create a key in each organization. A key created in claude.ai today is for its own organization only.

The developer should check the group's older credentials too. Existing keys from claude.ai or the Claude Console that already work across all organizations keep that access. If the group meets both conditions, the new cross-organization key is created at https://admin.claude.com/api-keys.